**An older audit key of ours sees every org. Will a fresh one behave the same?** *We're about to replace it and I'm assuming it's like for like.*

Don't assume that. A newly created Enterprise Admin API key with `read:org_audit` (the read-only scope for security audits) reaches only the organization you create it in.

A `read:org_audit` key that does reach all linked organizations, meaning the organizations under the same Claude Enterprise parent organization, has two kinds of cross-organization access. It can read the Compliance API of every linked organization. It can read the Plugins API only of those linked organizations that have access to it. A new key won't read either API outside its own organization through this scope. Only the primary owner can create the replacement.